A product designer, Jonas, has drawn up an agent workspace in his company's colors with its own layout. The team currently embeds a ready-made frame where agents join customers' browser sessions, and he asks how much of it he can restyle.

The answer for the Zoom Cobrowse SDK is that the agent portal UI cannot be customized with the iframe approach. That approach loads the Zoom-hosted portal into the agent's page with a token:

```javascript
iframe.src = `https://us01-zcb.zoom.us/sdkapi/zcb/frame-templates/desk?access_token=${token}`;
```

For a custom agent UI, the SDK's get-started guide in the Zoom plugin says to use npm integration with BYOP mode. BYOP, or Bring Your Own PIN, means that the app generates the code agents use to join, rather than Zoom. To ship Jonas's design, the team would move the agent side from the iframe to that npm integration.